Who decides how long a delivered Claude API trace is kept and who can read it? The observability service you picked does, since after delivery the OpenTelemetry data sits with that service, outside Anthropic, under its retention and access controls. Some spans go from your environment directly to your exporter instead; these are the SDK spans, produced by SDK tracing in your client.